"Common Drift and Breaks" is a troubleshooting guide in the Contact Center skill of the Zoom plugin, a partner-built Claude plugin kept in the GitHub repository anthropics/knowledge-work-plugins. The guide is organized by symptom, and under each one it gives likely causes followed by numbered checks. Five symptoms are covered: missing engagement context, Campaign SDK methods that throw, a native service that does not respond, a rejoin flow that fails, and behavior that changes after a release.